After the finance channels moved onto company-run machines, analyst Kenji Ramirez found that Claude could no longer reach a service it had used the week before.

Claude Tag grants such access through connectors in a bundle, and a channel rule attaches the bundle to channels by name. When the same rule chooses a self-hosted environment, the bundle's connectors might not work there. A self-hosted Agent Proxy helps: it lets sessions on your runners use the connectors that the proxy supports.

Federated connections are the exception. They require an Anthropic-hosted environment, so Claude can't use them in a self-hosted one, with or without the proxy. Kenji's administrator should first work out which kind of connection failed, because the proxy can fix only a connector it supports, and a federated connection won't work while sessions run on the company's runners.